The founder of a small bookkeeping firm, Ingrid, wants clients to click a button on her site and land in a meeting by next week. Her clients already know how Zoom looks, and she has no interest in a custom layout.

For a case like hers, the zoom-meeting-sdk-web skill in the partner-built Zoom plugin recommends Client View of the Zoom Meeting SDK for Web. It lists three conditions: the developer wants the familiar Zoom meeting interface, quick integration matters more than customization, and a full-page meeting experience is acceptable. All three describe Ingrid's project.

Client View takes over the full page and runs through the global `ZoomMtg` object with callbacks. Her developer installs `@zoom/meetingsdk` and imports it with `import { ZoomMtg } from '@zoom/meetingsdk'`. Had she needed the meeting inside one area of the page, the skill would point to Component View.